Adspirer Ads & Performance Marketing Agent, listed as a plugin on the Claude marketplace, includes two diagnostic services under reporting, analytics and attribution. Its listing names conversion-funnel diagnosis and conversion-tracking audits. The systems given for this work are GA4 (Google Analytics), Tag Manager and the Meta Pixel.